**Budgeting for citations: is the flag free on the input side?**

*I'm estimating costs before rollout. My assumption is that setting `"citations": {"enabled": true}` on a document block in the Claude API changes only the response format, so the input size stays identical. Safe to assume?*

Not quite. Turning citations on adds a small number of input tokens to the request. Two things cause it: the API makes additions to the system prompt, and it chunks your documents, which means dividing them into the smallest units that can be cited (sentences, for plain text and PDF documents).

The increase is slight, but it belongs in your estimate. Token counting is compatible with citations, so you can count a representative request with citations enabled and work from that number.